### Stuck on a pinned SDK version

**Question.** We can't bump our Anthropic Go SDK dependency until next quarter, but the Claude API response has a property our version's struct lacks. Do I need a second raw HTTP call just to read it?

**Answer.** You already have the data. Properties in the JSON response that the struct doesn't specify are collected in `ExtraFields`, a `map[string]respjson.Field` inside the response's `JSON` metadata field. Index it by the JSON key and call `.Raw()`:

```go
body := res.JSON.ExtraFields["my_unexpected_field"].Raw()
```

Swap in the real property name for `my_unexpected_field`. The result is the raw JSON value, which your code can parse however it needs. This map is useful for exactly your case: API features that are not yet present in the SDK.